**Briefing for lawyers sending a stakeholder summary**

*Subject:* the escalation reconciliation block in the `stakeholder-summary` skill (commercial-legal plugin, Anthropic's claude-for-legal repository).

*What the block is.* When Claude condenses a contract review for a business stakeholder, it adds a short status note comparing the approvers the review named with those who have actually been routed to.

*Why it exists.* A single review can send different findings to different people, for instance the Deputy GC, CISO, Privacy Officer, CFO and business owner. The plugin's `escalation-flagger` skill routes only one finding per pass. Absent a check, one of those approvers might receive the memo and the rest would never see it.

*Who it is for.* The block is internal-facing and speaks to you, the lawyer sending the summary, not to the stakeholder. For that reason Claude is told to keep every named approver in the reconciliation even when the stakeholder would not recognize the name. The skill observes that business stakeholders often do not know who the Privacy Officer or CISO is.

*Where it can go.* If the version the stakeholder reads needs to stay narrow, the reconciliation may appear in a "routing status" footer or in an attached note instead. It cannot be removed. The skill states its reason directly: "A summary that implies routing is complete when it is not is worse than no summary."

*How it affects length.* The block does not count toward the 200-word cap, since the skill classes it as housekeeping and not narrative. The body of the summary remains subject to the cap.